Once a Python history for Claude Fable 5.1 holds a system entry with `clear_at: "next_user_message"`, the request has to enable the beta behind it. Such entries are turn-scoped system messages, and their header is `mid-conversation-system-clear-at-2026-08-21`. The call below, where `client` is `anthropic.Anthropic()`, `tools` is the list of tool definitions and `messages` is the history, supplies the header alongside `model` and `max_tokens`. The Anthropic Python SDK takes it through the `betas` argument of `client.beta.messages.create`.

```python
response = client.beta.messages.create(
    model="claude-fable-5-1",
    max_tokens=16000,
    betas=["mid-conversation-system-clear-at-2026-08-21"],
    tools=tools,
    messages=messages,
)
```